**I assume I need to put `managed-agents-2026-04-01` into `betas` myself, or the `anthropic_beta_agents` data source won't send the right beta header. Correct?**

No. In the Anthropic Terraform provider (public beta), the `anthropic_beta_agents` data source always sends `managed-agents-2026-04-01` in the `anthropic-beta` header, whether or not you set `betas`. The optional `betas` argument, a List of String, is for extra header values. Those values are sent in addition to `managed-agents-2026-04-01` and in addition to whatever the provider's own `betas` setting contains.

```hcl
data "anthropic_beta_agents" "all" {
  betas = var.extra_betas
}
```

The header thus combines three things: the fixed Managed Agents value, the provider's `betas`, and the data source's `betas`.